**Giving Claude specialized expertise for document, data and file work**

An application built on the Claude API may need Claude to produce a document, analyze a set of data, or process a file. Anthropic's feature for adding specialized expertise in tasks like these is called Agent Skills, and the versions that Anthropic itself provides are the pre-built Agent Skills. When a request involves building a slide deck, for instance, the pre-built PowerPoint Skill extends what Claude can do for that job.